An engineer at an ad-tech firm is sketching a pipeline for generating small interactive games and wants to know which model another company trusted with the central job. In Anthropic's case study of Sett, a company that produces playable ads (mini-games used to acquire mobile game users), that model was Opus 4.5. It served as the core model at the heart of Sett's architecture and handled two tasks: planning the ad and doing the creative coding that brings it to life. Sett selected Claude after comparing it with other leading models on how much human work remained once the AI finished, and its CTO, Yoni Blumenfeld, said Claude showed a superior ability on Sett's creative coding tasks.